Routines, a Claude Code capability, were the subject of a Code with Claude session on building a proactive agent workflow with Claude Code. The session's description says that routines turn Claude Code into "a proactive teammate." It illustrates the phrase with one scenario: Claude Code reads a developer's repository and opens a pull request (PR) before the developer has opened their laptop.